**Q: Claude Code warned me about context and auto-compact. Does that mean I'm nearly out of my plan's quota?**

It doesn't, because a context or auto-compact warning is not a usage limit. It signals that your conversation has grown close to the session's auto-compact window, the threshold at which Claude Code summarizes older history to free up space.

The fix is to reduce token usage. Run `/clear` when you move to unrelated work, or tell Claude what to keep during summarization:

```text
/compact Focus on code samples and API usage
```

Plan limits use different wording, such as "You've hit your session limit" or "You've hit your weekly limit".